A high school history teacher wants the big question of her lesson and its closing task to grow from her state's real standard, not from a loose summary of it. For Social Studies, Anthropic's `k12-lesson-plan-creation` skill tells Claude to use the Learning Commons Knowledge Graph to find the authoritative standard statement for the topic and grade band. The skill's stated reason is that this grounds the lesson in the actual standard rather than a paraphrase. Claude resolves it with `find_standard_statement`, passing `academicSubject="Social Studies"` and the state as `jurisdiction`. The verbatim statement then goes in the lesson plan header under `**Standard:**`, and the skill says to let it anchor both the compelling question and the formative task.